**Declining to run an allowed custom tool after an interrupt**

You interrupted a Claude Managed Agents (beta) session with `user.interrupt` and no longer want to execute a custom tool that a workflow run's thread requested. The call might still be waiting, so silence won't clear it; each such call must be answered. Calls that ask for confirmation are cancelled by denying them. An allowed custom call is cancelled by an error result that explains why in `content` and has `is_error` true (`isError` in Java and PHP, `IsError` in C# and Go). A Python example, where `event` is the `agent.custom_tool_use` event:

```python
client.beta.sessions.events.send(
    session_id,
    events=[
        {
            "type": "user.custom_tool_result",
            "custom_tool_use_id": event.id,
            "is_error": True,
            "content": [{"type": "text", "text": "Cancelled: the user interrupted the session."}],
        },
    ],
)
```